# The Life of a Zoom Cobrowse Session, in Creation Order

The "Two Roles Pattern" guide in the Zoom plugin's cobrowse-sdk skill (found in Anthropic's knowledge-work-plugins repository) says that most real Zoom Cobrowse implementations create three objects, one after another. It presents this as the usual sequence in practice.

**First: the customer session record.** This object lives on the server. It holds four things:

- a `session_id`
- a generated PIN
- a status, which is either `active` or `revoked`
- an expiry timestamp

**Second: the customer token.** With the record in place, the next object is a token carrying `role_type=1`, the value that denotes the customer. The customer's browser SDK takes this token and uses it to start or share the session.

**Between the second and third steps: PIN validation.** The agent's credential waits on this check, so the sequence pauses here until a PIN has been validated.

**Third: the agent token.** After validation, a token with `role_type=2`, the value that denotes the agent, is created. Its job is to load what the agent works in, which may be the agent desk iframe or a custom agent UI.

Read from start to finish, the order runs from record to customer token to agent token. The first two objects both concern the customer, and the agent token comes last because it is made only once the PIN has passed validation.